`ProcessedAt` is a property on Claude Managed Agents session events (beta) in the C# SDK, and it can be null. It matters after a reconnect, when the client goes through the event history to work out which tool calls are still waiting. In that step, events with no `ProcessedAt` are ignored, and their IDs are not counted as handled. The live event loop makes a similar check on tool confirmations, since a queued one can still be dropped:

```csharp
case BetaManagedAgentsUserToolConfirmationEvent echo when echo.ProcessedAt != null:
```